# Briefing for counsel: risks and questions in subpoena-triage

**Subject.** The subpoena-triage skill (`/subpoena-triage`) in the `litigation-legal` plugin of Anthropic's claude-for-legal GitHub repository, which prepares a response plan for a subpoena served on the company.

**Risks the skill identifies.** It lists four failure modes. A recipient can miss the deadline or miss the window for a motion to quash. It can over-produce, waiving privilege or accepting burden that should have drawn an objection. It can under-produce and face contempt exposure.

**A point on timing.** According to the skill, objection deadlines often run from the EARLIER of two dates: the compliance date, or a fixed number of days after service. The word is "often", so the rule for the particular forum has to be researched.

**Framing.** The skill always works from the recipient's position, which is to respond, object or comply. That holds even where the `## Side` entry in the practice profile is plaintiff, because plaintiffs also commonly receive witness subpoenas and third-party requests directed at their own records.

**Questions counsel should expect.** The skill tells Claude to pause for the user in two situations.

*Posture.* When a matter's posture differs from the user's default side, Claude is to ask for confirmation before proceeding. The skill's own example is a defense practitioner who receives a subpoena in a matter where they are pro se for a family member.

*Thin research coverage.* When the legal research tool returns few or no results, Claude is to state how many came back from which tool and offer four choices: broaden the query, try a different research tool, search the web, or stop. Web results are tagged `[web search — verify]` and should be checked against a primary source before anyone relies on them.